**I restarted Claude Code, resumed my session, and now Claude can't reach my subagent by its name. Any fix?**

Give Claude the subagent's agent ID instead. To find it, look for the name in the metadata files for that session:

```text
~/.claude/projects/{project}/{sessionId}/subagents/agent-{agentId}.meta.json
```

The file containing the name has the ID in its file name, in the `{agentId}` position. After Claude sends one message by ID, the name works again, unless a newer agent has taken it. This fix is for ordinary subagents. One that launched as an agent team teammate is subject to the agent team limitations instead.